A compromised dependency is a threat to local Model Context Protocol (MCP) servers that exists even when the server's author is honest. A local server brings its full dependency tree with it, fetched at install time. If one package in that tree was compromised in a supply chain attack, the server is dangerous to run regardless of how trustworthy its author is.